Setting `ANTHROPIC_AWS_API_KEY` changes how the beta SDK client for Claude Platform on AWS authenticates when it is created with no credentials. The client then sends the key in an `Authorization: Bearer` header and does not sign with AWS Signature Version 4 (SigV4). The cause is credential precedence, the five-step order in which the client looks for authentication: this variable is step 4, and the default AWS credential provider chain is step 5. Credentials passed at creation (an API key, an access key pair or a profile) still rank above the variable.